An engineering manager wants her team's chat channel to hear about each automatic fix as soon as it is ready for review. Her first idea is to let the agent write the message. The Sentry autofix quickstart in anthropics/claude-quickstarts takes a different route in its Slack extension. The agent in each Claude Managed Agents session already asks the host, the Node server that started the session, to open pull requests through the `open_pull_request` custom tool. The extension posts the pull request URL to Slack from the `pr_opened` branch in `handleCustomTool`. The host sends the post, and the host writes its text. The quickstart's CLAUDE.md is explicit about the alternative: "Don't give the session a Slack tool."